**One of our engineers built a plugin on their own and has apparently been passing it around to colleagues. As an admin, how can I see who they've given it to?**

Since the Plugin is owned by a member rather than by the organization, call List Plugin Shares in the organization Plugins API on the Claude platform:

```
GET /v1/organizations/plugins/{plugin_id}/shares
```

It lists the shares that the Plugin's owner has given. Each share goes to one of three audiences: every member of the organization, an RBAC Group, or a single member. Results are ordered with the most recently granted share first, so your engineer's latest grant will be at the top.